One of Kenji's clients insists on English governing law, though his firm usually uses Delaware, and he wants that exception written down without changing the firm's defaults for everyone else. In the regulatory-legal plugin from Anthropic's claude-for-legal repository, the matter-workspace skill's `matter.md` template has a place for it. The Matter-specific overrides section holds any deviation from the practice-level playbook that applies to this matter and only this matter, and one of its examples is "Governing law: must be English law, not Delaware."

The template's other sections describe the engagement around that exception. Parties names the client and counterparty. Matter type carries a one-line rationale. Key facts runs 2–5 sentences on what the matter is about, who the stakeholders are, what is at stake and what makes it different from the default playbook. Related matters and Notes on confidentiality complete the file.